To start an infringement triage in Anthropic's claude-for-legal repository, a user can either supply the facts up front or let the skill ask for them. Supplying them means describing what happened and which right is in play:

```
/ip-legal:infringement-triage "former engineer took notes on our model architecture to a competitor — possible trade secret?"
```

The bare form prompts the skill to ask which right applies and what the facts are:

```
/ip-legal:infringement-triage
```

Both forms invoke infringement-triage, a skill of the ip-legal plugin.